# Three product requests, matched to a thinking `display` value on Claude Sonnet 5.6

Product owners describe what users should see, and developers translate that into a setting. On Claude Sonnet 5.6, the relevant setting is `display`, which belongs in the thinking configuration of a Messages API request. The Ruby SDK spells it `display_`, and the C# and Go SDKs spell it `Display`.

**"Show only the answer text."** Leave `display` unset. Claude Sonnet 5.6 then returns each `thinking` block with a signature and no text. The reasoning stays hidden, and so do the progress updates, which are the notes that the model writes between tool calls.

**"Tell users what the agent is doing, but skip the reasoning."** Choose `"updates"`. The response carries a summary of each progress update and nothing about the reasoning. This value works only with the `thinking-display-updates-2026-08-18` beta header.

**"Let users see how the model reasoned."** Choose `"summarized"`, which returns reasoning summaries along with the progress updates. In Python:

```python
client.messages.create(
    model="claude-sonnet-5-6",
    max_tokens=16000,
    thinking={"type": "adaptive", "display": "summarized"},
    output_config={"effort": "medium"},
    messages=[{"role": "user", "content": "..."}],
)
```

Claude Sonnet 4.6, Sonnet 4.5, Sonnet 4 and Haiku 4.5 use `"summarized"` by default. An application built on one of those models may therefore never have set the field, and it must now ask for summaries explicitly to keep receiving thinking text on Claude Sonnet 5.6.

For the second and third requests, the rendering rule is identical. Walk through the content blocks in arrival order, drawing every `text` block and every `thinking` block that isn't empty. The prompt offers another lever, since a developer can also ask Claude Sonnet 5.6 for progress updates there.